**Skills tab shows up in the Inspector, Events tab doesn't. Server declares both extensions. Why?**

The likely cause is the protocol era of your connection, because the two tabs have different conditions in the MCP Inspector web client. **Skills**, where you browse and fetch the server's skills, appears whenever the server declares the Skills extension (SEP-2640), in either the legacy or the modern era. **Events** is stricter: it needs both a server that declares the Events extension and a modern-era connection. On a legacy-era connection you'd get Skills but no Events. Over a modern-era connection, the Events tab lets you subscribe to the server's event types and watch occurrences arrive.